Working over raw HTTP, a developer at a craft brewery is sketching a thin client for the container templates behind a batch-planning agent. Out of habit he wrote the edit function with a `PATCH` request.

In Claude Managed Agents these templates are called environments, and an update is a `POST` to the same path that get and delete use. The full set is six operations:

```
Create   POST    /v1/environments
List     GET     /v1/environments
Get      GET     /v1/environments/{id}
Update   POST    /v1/environments/{id}
Delete   DELETE  /v1/environments/{id}
Archive  POST    /v1/environments/{id}/archive
```

Three of the six use `POST`, so the path tells them apart: the collection path creates, the `{id}` path updates, and the `/archive` suffix archives. His edit function should send `POST /v1/environments/{id}`, keeping in mind that the changes reach only new containers, while existing sessions keep their original config.